**What can a `post-session` script read?**

*Writing a cleanup hook for a Claude Code self-hosted runner (public beta, Team and Enterprise). How does it find the repos, logs, and session ID?*

The runner passes environment variables to this lifecycle hook, which runs before workspace teardown. Among them:

- `CLAUDE_RUNNER_SESSION_ID`: the tagged `session_...` ID.
- `CLAUDE_RUNNER_SESSION_UUID`: the same ID as a canonical UUID.
- `CLAUDE_RUNNER_EXIT_REASON`: how the session ended.
- `CLAUDE_RUNNER_WORKSPACE_PATHS`: absolute working-tree paths separated by colons, empty for zero-repo sessions.
- `CLAUDE_RUNNER_DEBUG_LOG_PATH`: the debug log, which is still on disk during the hook.
- `CLAUDE_RUNNER_API_BASE_URL`: the Anthropic API base URL for session-scoped calls.

On Claude Code v2.1.280 or later you also get `GIT_CONFIG_COUNT`, `GIT_CONFIG_KEY_n`, and `GIT_CONFIG_VALUE_n`, git settings the runner fixes for the git your hook runs.